Checking from a terminal which files are visible on the Claude API takes one curl request to the host `api.anthropic.com`, authenticated with an API key stored in `ANTHROPIC_API_KEY` and passed after the word `Bearer`:

```bash
curl https://api.anthropic.com/v1/files \
    -H 'anthropic-version: 2026-10-21' \
    -H "Authorization: Bearer $ANTHROPIC_API_KEY"
```

With no query parameters, the page size is the default of 20. This command invokes List Files, the `GET /v1/files` endpoint of the beta Files API.